Hana, a machine learning researcher, has written a notebook that opens with three pages on how transformers work and ends with a table of every request parameter. A reviewer suggests cutting both, and she wants to know why.

The cookbook-audit skill in the anthropics/claude-cookbooks repository, which audits Anthropic Cookbook notebooks, gives two reasons. First, cookbooks are not comprehensive explanations: they don't teach transformer architecture or probability theory. Their users follow them to solve problems they face today, are busy learning or building, and want to use what they learn for immediate needs. Second, cookbooks are not reference docs. They don't exhaustively document every parameter, and they link to appropriate resources in Anthropic's documentation as needed.

Hana removes the architecture lecture and replaces her parameter table with links to the documentation.